**So my Zoom Video SDK web app sometimes has its audio auto-play blocked, and I figured I'd read the reason out of the event payload. Does it include one?**

It doesn't. In the Zoom Video SDK for Web, `auto-play-audio-failed` fires when auto-play is blocked and has no payload at all. The audio event that carries `{reason}` is a different one, `host-ask-unmute-audio`, raised when the host asks for unmute. Two further audio events round out the group: `current-audio-change` reports a change in audio state with `{action, source?, type?}`, where `source` and `type` are optional, and `active-speaker` delivers the active speakers as `ActiveSpeaker[]`.